**Worked example: planning a 30-day cost report by project**

An analyst wants 30 days of cost from the Usage and Cost Analytics API on Claude Platform, using reports by project and project tag (beta header `analytics-usage-cost-2026-08-24`). Project tags are key and value labels, and this organization uses the key `cost_code`. The first draft groups like this:

```text
group_by[]=claude_project_id
group_by[]=tags.claude_project[cost_code]
group_by[]=cost_type
group_by[]=model
```

**Count against the five-dimension cap.** `claude_project_id`, `cost_type`, and `model` make three. The project tag doesn't count toward the cap, so the draft passes.

**Look for "another dimension."** The grouping limits exempt `claude_project_id`, project tags, `cost_type`, and `token_type`, and treat everything else as another dimension. Here `model` is one.

**Apply the limits.** With `model` included, daily (`1d`) or unset `time_bucket_width` allows just 3 days and up to 5 project tags, and `1h` and `1m` are unsupported. A 30-day range would return a `400` error.

**Revise.** Removing `model` leaves no other dimension. Daily or unset buckets then allow 31 days with up to 5 project tags, which covers the report. To look closer at a spike, the analyst can use `1h` for up to 3 days or `1m` for up to 6 hours. Each of those widths allows one project tag, so `cost_code` still fits.

**Narrow to one project.** Grouping by `claude_project_id` splits the rows by project, and each row's `claude_project_id` supplies an ID for a follow-up filter:

```text
claude_project_ids[]=claude_proj_...
```

If that project was upgraded, the analyst adds one such entry for every ID the project has.